Researching a specific company, analyzing financials, drawing intelligence from transcripts and comparing multiple entities are four uses that a Claude marketplace listing names for a plugin offering S&P Global data. In the listing's words, the solution is "ideal for company-specific research, financial analysis, transcript intelligence, and multi-entity comparisons". The plugin in question is Kensho's S&P - Deterministic Retrieval.